The 16,384-byte header limit of a Claude API telemetry destination is counted in a particular way by the Update a Telemetry Destination endpoint. The header set that results from an update must stay within the same limits as on create. When the request sets a header value, every stored value that it doesn't set counts as 4,096 bytes toward that limit, because its real length can't be read. Changing one header on a destination with four or more other headers therefore requires sending the other headers' values again in the same request.